The live state of Anthropic's JWKS polling for a federation issuer comes back whether one issuer is retrieved or many are listed, and archived issuers report it too. A null value is typical for inline-key issuers, which are never polled, and also appears before polling has begun or while the status is temporarily unavailable. The Anthropic Terraform provider exposes this state through the read-only `poll_status` attribute of the `anthropic_federation_issuer` resource.